# Lab exercise: predict, then measure, toolset token counts

In this lab you estimate input tokens for Claude's computer use and browser use tools, then check the estimates. A toolset is one declaration that brings in several member tools, and `configs` lets you disable members. Use the token counting endpoint for advance estimates and the response `usage` for exact counts.

**Step 1.** Declare `computer_toolset_20260801` with default members. Prediction: about 4,520 added input tokens, or about 4,590 on Claude Sonnet 5. The member definitions and the tool use system prompt are both inside that number.

**Step 2.** Disable `zoom` with `configs`. Prediction: about 410 fewer tokens.

**Step 3.** Switch to `browser_toolset_20260801` and record the count, then enable all four optional members. Prediction: an increase of about 880. Disable a member with `configs` and the count should fall.

**Step 4.** Run a short task with each tool and watch the totals climb. Both follow standard tool use pricing. Screenshot and zoom images in tool results are billed as image input. Computer use also spends tokens on tool execution results returned to Claude, and browser use on text results such as accessibility trees, page text, and console or network entries.

**If step 1 is far from your prediction,** check which figures you used. A system prompt overhead of 466–499 tokens, and about 735 input tokens per tool definition (measured with `computer_20250124`), describe only `computer_20251124` and `computer_20250124`.

**If a count runs high,** look for other declared tools. Bash and text editor tools carry their own token costs beside computer use. Beside browser use, so do those two, computer use and your own tools.